**Troubleshooting Claude voice mode: five common symptoms**

Voice mode is the spoken conversation feature in Claude Mobile (iOS and Android), Claude Desktop and the web, available on all plans. Find your symptom and work through the checks.

*Claude gets my words wrong.* Confirm that your device has granted Claude microphone permission. Move somewhere reasonably quiet, or change to push-to-talk mode, where you hold a button while speaking and let go when finished. Speak clearly and at your normal pace.

*The spoken reply stutters or drops out.* Voice mode works best on a stable internet connection, so check that. Close other apps that may be consuming significant system resources. Look at the battery level too, because processing voice draws more power than text does.

*Claude goes silent.* See whether you have hit your usage limits; voice conversations count toward the regular limits of your plan. Leave voice mode and enter it again, and make sure the connection is steady.

*Claude talks over me.* Shorten the pauses between your thoughts, or use push-to-talk so that you decide when Claude listens. Background noise can sometimes trigger a false interruption, so a quieter room may help.

*The app tells me to update.* On a phone, voice mode requires a recent version of Claude for iOS or Claude for Android. Install the update and try again. In CarPlay, or on a very old release of the app, the error may read differently. When your organization manages the app, ask your IT team to update it.